To read SEC filings for its weekly memo, the agent on the Research Desk (workshop sample code for Claude Managed Agents) works with the `edgartools` package, following the documentation in its edgartools skill. Access to EDGAR comes first, through an environment variable filled from a placeholder:

```
export EDGAR_IDENTITY="{edgar_identity}"
```

These two instructions form the first step of `research-desk/prompts/memo_task.md` in Anthropic's GitHub repository anthropics/cwc-workshops.